**Q: Some Plugins in our organization's marketplace were never given an install setting of their own. Where in Terraform can I see what applies to them?**

Look at `default_installation_preference`, a read-only string on the Anthropic Terraform provider's `anthropic_beta_plugin_marketplace` data source. For an organization plugin marketplace, it is the organization-wide setting that every Plugin in the marketplace gets when it has no setting of its own. The named values are `required`, `auto_install`, `available` and `not_available`, and a value the API does not yet name is returned as stored.

The attribute applies to organization marketplaces only. When the data source reads a member's personal plugin marketplace, `default_installation_preference` is null.